Whenever parking rates change, the developer of a city parking app edits a small snippet and then copies it by hand into a master prompt for the support chat. The two versions drift apart. Building the prompt in code removes the copying step. Anthropic's Claude customer support example, a Python insurance chatbot for Claude Opus 5.6, writes each section as a separate constant and merges them with `" ".join(...)`, which places a single space between the pieces:

```python
TASK_SPECIFIC_INSTRUCTIONS = " ".join(
    [
        STATIC_GREETINGS_AND_GENERAL,
        STATIC_CAR_INSURANCE,
        STATIC_ELECTRIC_CAR_INSURANCE,
        EXAMPLES,
        ADDITIONAL_GUARDRAILS,
    ]
)
```

The three `STATIC_` strings with company and product information come first, the sample conversations second, and the dos and don'ts last. The parking developer substitutes constants for rates and permits and keeps that sequence.